**Q: We generate very long documents in batches, sometimes past 128,000 output tokens in one turn. Which Claude models allow that, and should this pipeline move to Claude Opus 5.6?**

Keep that pipeline where it is. With the `output-300k-2026-03-24` beta header, the `max_tokens` cap for batch requests rises to 300,000 on these models:

* Claude Opus 5.5
* Claude Opus 5
* Claude Opus 4.8
* Claude Opus 4.7
* Claude Opus 4.6
* Claude Sonnet 5.5
* Claude Sonnet 5

Claude Opus 5.6 doesn't have this extended batch output. A batch request to it fails once `max_tokens` goes above 128,000, and the header makes no difference. Batch work that fits within 128,000 output tokens isn't blocked by this limit, but a workload needing more in a single turn belongs on your current model.